A public radio station wants an agent that finds quotes in old show transcripts and does nothing else. The developer began by switching off unwanted abilities one by one, and keeps wondering what he missed.

Claude Managed Agents (beta) allows the opposite approach: turn everything off in `default_config` (java, php: `defaultConfig`; csharp, go: `DefaultConfig`), then name each needed tool in `configs` with its own permission policy. In Python:

```python
tools = [
    {
        "type": "agent_toolset_20260401",
        "default_config": {
            "enabled": False,
            "permission_policy": {"type": "always_ask"},
        },
        "configs": [
            {"name": "read", "enabled": True, "permission_policy": {"type": "always_allow"}},
            {"name": "grep", "enabled": True, "permission_policy": {"type": "always_allow"}},
        ],
    },
]
```

Only `read` and `grep` are on, and both change nothing, so `always_allow` fits them. The `always_ask` entry in `default_config` is a fallback. If a colleague later enables another tool and gives it no policy, that tool uses `always_ask`, and its calls wait for approval.